Kwame came to Electron from web development, and his meeting window sends messages to the part of the app that runs behind it. So far that part acts on whatever arrives. He wonders whether messages inside his own app need checking. The security baseline in the Zoom plugin's Meeting SDK Electron setup guide, published in Anthropic's knowledge-work-plugins repository, says they do: "Validate all IPC boundaries between renderer and main process."

IPC stands for inter-process communication, the messaging between Electron's renderer process and its main process. The rule bears directly on a Zoom Meeting SDK integration, because the guide's setup checklist has developers wire preload/main process APIs for SDK invocation. Kwame should add validation at each point where the renderer and the main process exchange messages, since the guide asks for all of these boundaries to be validated.